One missing analytics read should cost a meeting prep only one piece of content. For that reason the results sit within Portfolio Review under three independent labels (**Volatility & risk drivers**, **Stress test impact**, **Allocation vs. closest model**), and any one can be omitted while the others remain. No separate analytics section is added at the end of the document, and Talking Points carries the risk flags and fund-health ideas in plain English. This layout belongs to the prep document built by `/pre-meeting` in Anthropic's Claude for Financial Advisors plugin.